To pull values out of Claude's replies, a karaoke playlist generator turns each response into JSON and parses it back into a hash. The Ruby developer did this to reach any field by name, including one the gem may not know about.

The round trip is unnecessary. All parameter and response objects in the Anthropic Ruby SDK inherit from `Anthropic::Internal::Type::BaseModel`, which offers two direct ways in. Bracket syntax, `obj[:prop]`, reads any field, unknown ones included. Pattern matching, `obj => {prop: prop}`, destructures known fields.

```ruby
message = anthropic.messages.create(
  max_tokens: 1024,
  messages: [{role: "user", content: "Suggest five duets"}],
  model: Anthropic::Model::CLAUDE_OPUS_5_6
)

message => {content: content}             # known field
puts(message[:my_undocumented_property])  # placeholder name for an unknown field
```

The developer can pattern-match on known fields such as `content` and use brackets for a field that the SDK's types do not list.